Updating a Zoom Phone device and updating that device's provision template are separate requests with different HTTP methods. The device is changed with `PATCH /phone/devices/{deviceId}`. Its provision template is changed with `PUT /phone/devices/{deviceId}/provision_templates`. In the Zoom Phone API endpoint inventory that the Zoom plugin carries in Anthropic's knowledge-work-plugins GitHub repository, the PUT request has the operation ID `updateProvisionTemplateToDevice`.